**Writing progress updates and the final result that follows them**

Progress updates for async tool calls on the Claude API are running results sent while work continues. Their `content` states that the work is still running, gives the job ID, and adds only output that hasn't been sent before. Sometimes an update turns out to have carried the last of the output. The call then still gets a final result with short `content`, such as `Job 12 has finished.` The API does accept a `completed` result with no `content`, but Claude might respond to it by calling `wait` for more output.